**When Claude boots an extra simulator**

Suppose every running iOS simulator is occupied by other parallel sessions and one more session needs a device. Claude starts an additional simulator if the Mac is still under its allowance, which is roughly one running simulator for each 8 GB of memory. Devices don't all weigh the same in that count, since one that has some of its iOS services off is counted as half. The allowance is the running-simulator limit of the iOS Simulator pane, available in public beta in Claude Code Desktop on macOS.